A nightly job at a large manufacturer copies a 2,600-person engineering group into an internal directory. It makes one request and saves the result, and most of the engineers never appear.

The job needs to page through the Claude API's List Compliance Group Members endpoint, `GET /v1/compliance/groups/{group_id}/members`, which returns at most 1000 results per request and 500 by default. Each response includes `has_more`, a boolean that says whether more records exist beyond the current result set, and `next_page`, the token for the next page. When `has_more` is true, the job passes that token unchanged as the `page` query parameter:

```bash
curl "https://api.anthropic.com/v1/compliance/groups/$GROUP_ID/members?page=$NEXT_PAGE" \
    -H 'anthropic-version: 2026-10-21' \
    -H "Authorization: Bearer $ANTHROPIC_COMPLIANCE_API_KEY"
```

Here `NEXT_PAGE` holds the previous response's `next_page` value. The job repeats the request until `has_more` is false.